Claude Science in Claude runs code in the cloud by default. You can also have it run code on your own computer, server, lab machine, or cluster. The old Claude Science desktop app, which has closed, ran code on your computer or a Linux server, as well as on any remote compute that you had connected to it.